**Checklist for a 400 after adding the advisor tool**

*I'm writing our on-call runbook. When a Claude API request with the beta advisor tool comes back as `400 invalid_request_error`, what should people check about the model choice?*

Put two checks in the runbook. The first is the pairing of the executor (the request's top-level `model`) with the advisor (the `model` in the `advisor_20260301` tool entry). The advisor must be at least as capable as the executor, and an invalid pair is rejected. For example, `claude-opus-4-6` is not a valid advisor for a `claude-sonnet-5` executor, while `claude-opus-4-7` is. The second check is data retention. An advisor model that requires it, such as Claude Opus 5.6, produces the same error when the organization doesn't meet the requirement, and `claude-opus-5-5` is the model to use there.